SlidesGPT is a plugin listed in the Claude marketplace, where it can be added to Claude. Its job is to make presentations and slides with AI, and its listing sums up the purpose in one line: "Make presentations and slides, export to PowerPoint". The plugin therefore covers both the generation of a presentation and the export of the result to PowerPoint.